**Putting `effort` in the override's `model` object**

`effort` must appear in the override itself whenever a Claude Managed Agents session both overrides the agent's model and needs a particular effort level. The override is a `model` object given at session creation that replaces the agent's `model` in full, so the level has to be written there. It must be a level that the named model supports; otherwise the API returns a 400 error. This `model` object runs the session on `claude-opus-5-6` at `high`:

```json
{"id": "claude-opus-5-6", "effort": "high"}
```